The Console Admin API key is an Admin API key that an organization admin creates in Claude Console, and it is the key type for access to the Compliance API's Activity Feed, the record of who did what and when. Its `read:compliance_activities` scope depends on timing. The key carries that scope only if the Compliance API is enabled for the organization at the moment the admin creates it.